An address ending in `@accepted-by-link.invalid` in Anthropic's Compliance API activity feed (`GET /v1/compliance/activities`) is a placeholder. It shows up when someone accepted an invitation to a Claude artifact using an account with a different address from the one invited. To recover the address the invitation went to, look up the `claude_artifact_invite_created` activity carrying the same invitation ID. The placeholder appears in the `invitee_email` field of `claude_artifact_invite_accepted`, which otherwise holds the invited address itself.